**My Claude responses now contain thinking blocks whose `thinking` field is empty. Did extended thinking break?**

Check whether your request sets `thinking.display: "omitted"`, because that setting produces exactly this result. Anthropic launched the `display` field for extended thinking on March 16, 2026, so that developers could leave thinking content out of responses and get faster streaming. With the value `"omitted"`, the Claude API still returned thinking blocks, but each had an empty `thinking` field. The block's `signature` was preserved for multi-turn continuity, meaning continuity across later turns of the conversation. Omitting the text was not a discount: billing stayed unchanged, and the benefit was streaming speed.